`window.__verify` is the agent handle in Verifiable React, the todo sample in anthropics/cwc-workshops. It is a structured, versioned API for machine consumers. A unit here is a registered component or feature, a fixture is a named render configuration, and a verifier is a module that checks a mounted unit.

```js
__verify.manifest()       // every unit × fixture × verifier
__verify.current()        // structured result for what's mounted
await __verify.runAll()   // run the full matrix, return results
```

The `/verify` dashboard is a human rendering of the same data, so agent and human see the same truth.